The authorization endpoint is the sign-in URL of an OAuth authorization server, such as `https://sso.example.corp/authorize`. For an MCP server behind a Claude Enterprise MCP tunnel, the member's browser is what calls this endpoint, so it has to be public or on a corporate network that the member's device is on. That determines where you verify sign-in: use a device that can reach the authorization endpoint when you connect the server's connector in claude.ai.